**Swapping the scaffold runner for a homegrown one**

*We used `/claude-api build-eval` on one project, but another team's Claude app has its own Python runner. I assume any runner that prints scores gives the same guarantees?*

It doesn't. `runner-scaffold.mjs`, the eval runner scaffold in the `/claude-api` eval workflows, makes two assertions by default. One covers which model served the requests. The other covers request retries, which must back off with jitter and be counted. A runner that you supply yourself has to be checked for both explicitly before the first round of `/claude-api hillclimb`. For the model, run one smoke case and read `model` from the response instead of from the config. For retries, confirm that jittered backoff is in place and that the retries are counted rather than absorbed.